Hamid engraves wooden cutting boards, and he wants buyers to enter their wording on the Etsy listing itself. He would also like to charge a little more for the engraving.

The add-personalization skill, part of the Variations & Personalization for Etsy plugin for Claude, handles this. Personalization is a field that the buyer fills in, and the skill sets it up in one of three forms: a text field, a dropdown or a photo upload. It comes with clear instructions for the buyer and an optional extra price.

For Hamid, a text field holds the wording, the instructions tell buyers what to enter, and the extra price covers the engraving. A seller who doesn't want to charge more can leave that price off. The skill is meant for cases like his, where a seller offers custom, engraved or printed items.